**Q: My understanding is that the Claude directory submission portal only takes a link to a hosted MCP server. Is that right? My stuff lives on GitHub.**

No, a remote MCP server is only one of two options. The Claude directory submission portal, which Anthropic offers to developers on paid Claude plans, accepts two kinds of plugin submission. You can point the portal at a remote MCP server, or you can submit a GitHub repo that bundles MCP servers and skills. If your project is a GitHub repository packaging MCP servers together with skills, the second route fits it. Whichever form you choose, the submission is validated and safety-scanned as soon as you send it.